**I've seen plenty of legal tools with a standard disclaimer. Isn't the outside counsel warning in the corporate-legal `/written-consent` skill just more of that?**

The skill says otherwise. In listing its own limits, `/written-consent`, from Anthropic's claude-for-legal repository, states that it does not replace outside counsel review for major transactions and that "the scope warning is genuine, not boilerplate." That scope warning describes the skill as designed for day-to-day consents with direct precedents, such as officer appointments and equity grants. It says outside counsel review is prudent for major one-off actions, M&A transactions among them, regardless of what the skill produces.